**What happens once I start the main skill in MCP Server Dev? I'd like to know the steps before I dive in.**

The main skill is `build-mcp-server`, the core and entry skill of the MCP Server Dev plugin for Claude. It runs a structured workflow of five phases for building an MCP (Model Context Protocol) server:

1. It questions you about your use case.
2. It recommends a deployment model.
3. It selects a tool-design pattern.
4. It picks a framework.
5. It scaffolds your project.

Scaffolding the project is the last phase, so the decisions about deployment, tools and framework are made before it.